**Claude as a capable assistant**

The capable-assistant view of Claude is the key takeaway of the "being clear and direct" lesson in the Claude Academy course "Claude with Amazon Bedrock". The course advises treating Claude as an able assistant who needs clear direction, not as someone who has to guess what the writer wants. Its practical guidance follows from that view: start the prompt with a direct action verb and be specific about the task.